**Decision guide: which loop does this lesson need?**

Teaching AI Fluency, a Claude Academy course, gives instructors two loops to teach. An instructor who is planning a class session can pick the focus by asking what the students need to practice.

**Focus on the Delegation-Diligence loop when** students need to make strategic choices about their work with AI. This is the loop that students leverage for responsible design and decision making, and it sets the direction of a collaboration.

**Focus on the Description-Discernment loop when** students need to handle the interaction itself. If they send one prompt, take the answer and stop, this loop addresses the gap. It carries students from commands to conversations, and from isolated prompts to sustained exchanges in which context and understanding come to be shared with the AI.

**How the two relate.** The choice concerns emphasis, because the course presents the loops as nested systems. Strategic decisions made through Delegation-Diligence create a container. Tactical interactions in Description-Discernment then fill that container with rich, iterative exchange.

**Planning lessons for both.** The course's own exercises keep a single scenario across the change of focus. In the roughly 10-minute exercise "Creating Your Loop Scenario", an instructor picks up the AI conversation from Exercise 2 and informs the AI partner that the new task is a Description-Discernment lesson built on the scenario already in use. The result is a concrete lesson plan for teaching that loop.